A backend engineer has to support three views in a ticket tracker: a project's work by status, one person's assigned work, and everything in a sprint. She wants to see how a single DynamoDB table could serve all three. Anthropic's archived repository anthropics/riv2025-long-horizon-coding-agent-demo covers this in `prompts/canopy/BUILD_PLAN.md`, the plan for the Canopy project management app.

The plan defines three global secondary indexes (GSIs), each with its own partition key (PK) and sort key (SK):

```
GSI1: project + status  (PK=projectId, SK=status#sortOrder)
GSI2: assignee          (PK=assigneeId, SK=updatedAt)
GSI3: sprint            (PK=sprintId, SK=sortOrder)
```

GSI1 answers queries by project and status. GSI2 answers queries by assignee, sorted on `updatedAt`, and GSI3 answers queries by sprint, sorted on `sortOrder`.